**Q: One of our preserved-thinking 400s from Claude ended with "starting at `messages.2`", and another had no such ending. Is the second one truncated?**

Not necessarily. With `prefix_mismatch_behavior` set to `"error"` (beta header `thinking-binding-controls-2026-08-01`), the Claude Messages API rejects a replayed `thinking` block whose preceding conversation changed. The 400 text states, in sentence form, the same diagnosis as the unpublished `anthropic-thinking-prefix-mismatch` response header, which helps code that never sees headers. It usually closes by naming the first changed path:

```text
Content that preceded this block when it was created is missing from this request, starting at `messages.2`.
```

That closing sentence is worded differently depending on the kind of edit, and sometimes it is absent. Log it when it appears, but handle the error without requiring it.